**PDF documents with Claude on Amazon Bedrock**

Claude on Amazon Bedrock reads and analyzes PDF documents as easily as it handles images. That ability supports three broad kinds of workflow: document analysis, summarization, and question answering over a file's contents.

A developer who has already sent an image to Claude through Bedrock will find the process familiar. A user message carries a list of content blocks, and one of those blocks holds the file. The difference is in how the file is specified. A picture travels in an `"image"` object, while a PDF travels in a `"document"` object. The document object has three required fields, `"format"`, `"name"` and `"source"`, which state the file type, label the document and supply its bytes.

Once the message arrives, Claude analyzes the entire content of the PDF. Multi-page files are within its reach, including those with complex layouts, embedded images and structured information. A demonstration from Claude Academy used a PDF of the Wikipedia article on Earth, and Claude summarized it successfully.

The tasks that Claude can perform on a PDF fall into five groups:

- Extracting and summarizing the key information.
- Answering specific questions about what the document says.
- Analyzing the document's structure and formatting.
- Processing documents of multiple pages efficiently.
- Working with files that mix text and images.

All five begin with the same message shape: a document block for the PDF and a text block that says what Claude should do with it.